# The probe-sdk Skill in the Zoom Plugin

Anthropic's knowledge-work-plugins GitHub repository contains a partner-built Zoom plugin, a Claude plugin for planning, building and debugging Zoom integrations. One of its skills, stored at `partner-built/zoom-plugin/skills/probe-sdk/SKILL.md`, is a background reference for the Zoom Probe SDK. Its subject is preflight diagnostics: checks run on a user's device and network before a meeting or session workflow begins.

The skill's frontmatter declares how it is reached:

```yaml
name: probe-sdk
user-invocable: false
triggers:
  - "probe sdk"
  - "zoom probe"
  - "@zoom/probesdk"
  - "media diagnostics"
  - "network diagnostic"
  - "preflight check"
  - "diagnose audio video"
  - "browser compatibility diagnostics"
  - "diagnostic report"
```

As the `user-invocable: false` line shows, the skill is marked as not invocable by the user. Its description says to use it after routing to a preflight workflow, when the work involves testing browser compatibility, media permissions, audio or video diagnostics, and network readiness before users join. The nine trigger phrases match that purpose. Three of them name the SDK itself, and the other six describe diagnostic work such as a preflight check or a diagnostic report.

The skill also sets a limit on what the Probe SDK is for. It describes the SDK as the tool for client-side diagnostics and readiness scoring, covering device, network and browser capability. Joining a meeting or a session falls outside that scope, so a request about the join itself is not a Probe SDK request, even though the diagnostics are run just before users join.